**Q: Every single message I send in Claude Code now fails with ``Invalid `data` in `redacted_thinking` block``. I assume the conversation is a write-off and I have to start over?**

Not necessarily. Check your version first. Before v2.1.282, Claude Code held on to a `redacted_thinking` block after the API refused it, which made each later turn fail with that same 400 error. If you are on v2.1.281 or earlier, run `claude update` and then resume the session. Newer versions leave the earlier thinking out of the request and retry once, so the session can carry on.

Starting over is the fallback. Should the error persist, run `/clear` to begin a conversation that doesn't carry the refused block.